**Three models listed, and the second is overloaded**

Suppose the requested model refuses and the first model in `fallbacks` is overloaded or rate limited. The Claude API doesn't move on to the following entry, and it doesn't pass along a 529 or 429. The caller gets the earlier model's refusal. To spot the cause in server-side fallback (beta), read `stop_details.recommended_model`, which holds the unavailable model. One exception applies: a model shut off by a workspace rate limit of 0 yields `null` in that field.